**Three work items, three sandboxes**

If three work items are claimed in a self-hosted Claude Managed Agents (beta) environment that uses a spawn script, the script runs three times. Every run starts a new sandbox dedicated to a single session and hands it the session details. The script does no claiming itself. That job belongs to a poller on the host, which the `ant` CLI provides. For a script saved as `spawn.sh`, the command that starts this poller is:

```bash
ant beta:worker poll --on-work ./spawn.sh
```